# Design note: reporting connector usage over a date range

A multi-day report on the Claude API's Get Connector Usage endpoint (`GET /v1/organizations/analytics/connectors`, Claude Enterprise plan, `read:analytics` scope) should use rollup mode, in which `starting_date` and `ending_date` replace `date` and the server aggregates the window. Fields roll up by different rules.

**Exact: users.** `distinct_user_count` gives distinct users for a single day, and in rollup mode it is recomputed as an exact distinct count over the whole window. It is never a sum of days.

**Exact, with a start date: credentials.** `managed_auth_distinct_user_count` (organization-managed credentials) and `individual_auth_distinct_user_count` (users' own credentials) count distinct users with at least one qualifying day, provided the entire window starts on or after 2026-07-01. Their null-versus-0 rule and their rule for mint events (managed credentials being provisioned) then apply to the window. An earlier start makes every managed-auth field null, with no partial-window value.

**Approximate: Office sessions.** Under `office_metrics`, the keys `excel`, `outlook`, `powerpoint` and `word` each report `distinct_session_connector_used_count`, the distinct Office Agent sessions that used the connector. Range values carry a typical error under 2%, and aggregated rows show null where a distinct count cannot be computed.

**Summed: tool calls.** `read_call_count`, `write_call_count` and `unclassified_call_count` are added across days, but a window extending before 2026-05-29 yields null instead of a sum of its covered days. The server enforces both rules. The fields are also null, never 0, if the read/write split is not enabled for the organization.

A non-null call total can still have uneven coverage, because classification is forward-only per surface. It began on 2026-05-29 for Claude in Office, 2026-05-30 for Claude Code, 2026-06-01 for claude.ai and 2026-06-02 for Cowork, and Cowork clients older than annotation forwarding contribute to `unclassified_call_count`.